**Matching your style and speeding up review in Claude Cowork**

If you want to know which parts of a draft to check first, put the line "flag anything you're not confident about" in your Claude Cowork prompt. If you want the draft to follow your structure and voice, give Claude something to match by placing a sample you like in the folder it works from. Both habits apply to deliverables like a competitive matrix and gap brief.